A good AI diligence statement, which acknowledges how an AI tool like Claude contributed to a piece of work, does four jobs at once. It builds trust with the audience by showing thoughtful use of AI. It demonstrates professional judgment by documenting the verification process. It protects the author by creating a clear record of their role in the final output. It also contributes to organizational learning, because visible AI use lets teams develop shared standards.